If the Zoom Meeting SDK Web Client View interface appears but the user cannot get into the meeting, the suspects are invalid meeting data or an incorrect role, password or ZAK field, the ZAK being a credential used for host start flows. This diagnosis comes from the "Fast Decision Tree" in the 5-Minute Preflight Runbook for Web Client View, a file in the Zoom plugin of Anthropic's knowledge-work-plugins repository.